Priya runs the project office at an architecture firm. She has been stuffing codes into Claude project names, like "Library renovation CC-1042," and wants a cleaner way to report costs.

Project tags in Claude Enterprise, available to eligible organizations, give those codes a proper place. They use two pieces. The tag is the category she reports on, such as `cost_code` or `client_matter`. The value is the code itself, such as `CC-1042`. For the library project, the tag `cost_code` would hold the value `CC-1042`.

Each tag holds one value per project, so a project can't carry two cost codes under `cost_code`. A project can have up to 16 tags, which leaves room for several categories. Tag names and values are visible to all users in the organization, so Priya should keep sensitive information out of both.